`model_context_window_exceeded` is the stop reason that Claude Sonnet 5.6 returns when a response fills the context window. A stop reason is the value in a Messages API response that says why generation ended. Developers migrating from Claude Sonnet 4 should add this value to the code that handles stop reasons, so that a response cut off at the context window limit is recognized.